**Q: What's the layout of the write-up that `/legal-clinic:client-intake` produces?**

The skill, from the legal-clinic plugin in Anthropic's claude-for-legal repository, outputs an intake summary with these sections in order:

1. Bottom line
2. Client's situation (in their words), the client's narrative before legal categorization
3. Legal issues identified, split into primary issues and cross-practice-area flags
4. Key facts, a table with Fact, Source and Documentation columns
5. Conflict check
6. Triage
7. Deadlines to log, omitted if the intake surfaced none
8. Jurisdictional notes
9. Supervision flags
10. Verification prompts for the student
11. What this summary does NOT do

Above them, a header line records the date, the student who did the intake, and the practice area.